**Is agent view in Claude Code only useful for one-off tasks? I have a looping job that keeps a dashboard updated.**

It handles looping jobs as well. Anthropic listed managing long-running agents among the patterns it observed from early users of agent view, the Claude Code feature that shows all your sessions in one list. Its examples were PR babysitters, dashboard updaters and other looping jobs. These agents show their next run time right in the agent view list, so a dashboard updater like yours would display when it is due to run again alongside your other sessions.